# Deciding What an MCP Tool Should Return

The Node/TypeScript guide in Anthropic's mcp-builder skill (anthropics/skills repository) answers three questions about tool output. Its advice covers v1 of `@modelcontextprotocol/sdk`, and it is intended only for projects already built on v1.

**Is the output meant to be human-readable?** Return Markdown, the default value of the tool's `response_format` input. Structure the text with headers, lists and formatting so that it is clear. Put related information together in logical groups, and leave out verbose metadata. Rewrite timestamps in a form that people can read. When a record has both a display name and an ID, show the name followed by the ID in parentheses, as in John Doe (U123456789).

**Is the output meant to be machine-readable?** Return JSON, which the caller selects by passing `"json"` as `response_format`. The data should be complete, structured and suitable for programmatic processing. Every available field belongs in it, metadata included, and field names and types should be consistent.

**Could the response be too large?** Define a ceiling on size to prevent overwhelming responses. The guide places a constant at module level in `constants.ts`:

```typescript
export const CHARACTER_LIMIT = 25000;  // Maximum response size in characters
```

The unit is characters, and the guide's search tool tests the generated result against it with `result.length > CHARACTER_LIMIT`. When that test is true, the tool truncates its data and tells the caller that it did so.